**I assumed the Neon connector for Claude could only look at my tables. It can't actually run queries, can it?**

It can. According to its Claude marketplace listing, the Neon connector runs SQL and transactions on Lakebase Postgres, and you ask for that work in natural language. Looking at tables is covered too: the connector can inspect table schemas and diff them, which means showing how one schema differs from another. Keep in mind that you choose between read-only and full access when you authorize the connector over OAuth, and that the listing tells users to always review and authorize actions before execution.